"If it gets the identical instructions every round, why wouldn't it just do the identical thing every round?" A skeptical tech lead raises this while reviewing a teammate's proposal to let Claude Code repeat a task automatically.

The README of the Ralph Loop plugin for Claude Code answers with what it calls a self-referential feedback loop. The lead is right about one half: the prompt never changes between iterations. What changes is the project around it. Claude's previous work persists in files, so each iteration sees the modified files and the git history. According to the README, Claude improves autonomously by reading its own past work in those files. The plugin's Stop hook, which blocks Claude's exit and feeds the prompt back, supplies the repetition, while the files and git history carry progress from one pass to the next.